Marta runs IT for an architecture firm and has just rolled out Claude Desktop on third-party (3P). Within a week, staff are adding their own tools and skills, and she wants one place to decide what they may add. Her managed configuration has four keys for this. Each defaults to `true`, and setting one to `false` closes that route:

* `isLocalDevMcpEnabled`: users can't add local MCP servers in Settings.
* `skillCreationEnabled`: users can't create or upload skills in the app.
* `userPluginUploadsEnabled`: users can't upload plugins or create them with Claude.
* `userPluginMarketplacesEnabled`: users can't add or use their own plugin marketplaces in the app.

Marta can set any of the four keys. Because the default is `true`, a key that she never touches leaves that kind of user extension allowed.